**Decision guide: should some turns of a thinking conversation go to a different Claude model?**

Any harness that spreads one Claude API conversation across models and replays earlier `thinking` blocks meets the *model check*. This check is separate from the *prefix check*, which tests that the earlier conversation is unchanged, and the two share the same response. It applies whether the motive is a cheaper model for easy turns, a fallback for an unavailable primary, or an upgrade. Three questions settle the choice.

**Can the target model read the existing blocks?** A block is readable by the model that wrote it or by one of a fixed set of other models. Readability is therefore a property of the specific pair of models.

**Which way does the switch go, and does the turn need the earlier reasoning?** As of 2026-09-03, direction affects whether prior reasoning is used and has no bearing on whether the request succeeds.

| Switch | Earlier reasoning on that request |
|---|---|
| Claude Opus 5 or Claude Fable 5 to Claude Fable 5.1 (upgrade) | Kept and read |
| Claude Fable 5.1 to Claude Opus 5 or Claude Fable 5 (downgrade) | Left out of the call |

A downgrade suits a turn that can be answered without the earlier reasoning. A turn that depends on it should stay on a model that can read the blocks.

**Does the hosting platform change the answer?** It does not. If one model reads another's thinking blocks, it reads them on every platform that offers both models, including Amazon Bedrock and Microsoft Foundry. One routing table can serve all of those deployments, with the caveat that the account rules for preserved thinking still apply.